A site reliability engineer at an online grocery service can follow an order through every microservice on her tracing dashboard, except for the step where a Go service calls Claude. Someone wrapped each call in homemade timers and log lines, which never line up with the other traces.

OpenTelemetry export, launched in beta on October 14, 2026, fits this gap. It lets you trace Messages API requests and Claude Managed Agents sessions in your own observability platform, using spans, the units that make up a trace.

Spans can come from two places. The Claude SDK emits them in Python, TypeScript, C#, Go, Java, PHP, and Ruby, which covers her Go service. To get spans from the API itself, she adds an OpenTelemetry destination in the Claude Console.